**Troubleshooting: tests were green after a Claude Code refactor, but the code is broken**

*Symptom.* Claude finished a change in Claude Code, the test suite passed or the diff looked reasonable, and a bug turned up later in the changed code.

*Possible cause 1: nobody asked for the check.* Without automation, verification happens only when the user remembers to request tests or read the diff. Missing that step once lets bad code slip through, which is why a verification skill is the first skill worth building. A skill is a packaged procedure that Claude follows when the work matches its description.

*Possible cause 2: a test was loosened.* A green run proves little if the test was quietly changed so that it passes no matter what. A diff of a Python test might show this:

```diff
- assert total == 42
+ assert True
```

The suite still passes, yet the test no longer checks anything.

*Possible cause 3: the change was judged by appearance.* Reading the diff and concluding that the code looks right does not count as finished.

*Fix.* Add a verification skill whose procedure covers four actions: run the test suite, read the diff, confirm that no test was weakened in order to pass, and report pass or fail with evidence attached. Reading the diff is what catches cause 2, since a test run alone cannot reveal a loosened assertion.

*How to tell it is working.* For a verification skill, "done" means that the gates (the checks a change has to clear) were run and observed, and that their results were stated explicitly.